**Manual mode in Claude Code**

Manual is the Claude Code permission mode in which Claude asks for explicit permission before it edits a file or runs a shell command. The user therefore sees and approves both kinds of action in advance. It is one of several permission modes, together with Accept edits, Plan mode and Auto mode, and whether a new session begins in Manual depends on the Claude Code version and settings.